**Hi all, first week with Claude Managed Agents. I defined an outcome with a rubric, and I'd love to watch the grading happen. Is there a grader endpoint I'm supposed to subscribe to?**

You already have what you need: the session's standard event stream. Managed Agents (beta) reports grading through three events, `span.outcome_evaluation_start`, `span.outcome_evaluation_ongoing` and `span.outcome_evaluation_end`. They mark the grader beginning an iteration, a heartbeat while it works, and the finished verdict.

All three come through `sessions.events.stream` or `sessions.events.list`, alongside the usual `agent.*` and `session.*` events, so you pick them out by `type`. No extra header is required for outcomes either, because the SDK sets `managed-agents-2026-04-01` automatically on all `client.beta.sessions.*` calls.